**Why is `email_address` null when I fetch a remote session's messages from the Compliance API? The user definitely has an email.**

That is by design on this endpoint. The response from `/v1/compliance/apps/sessions/remote/{session_id}/messages` (Claude Enterprise only) has three top-level parts: a `session` envelope describing the session, the paginated `data` array of messages, and `next_page`. In that envelope, three fields are always `null`:

- `user.email_address`
- `started_by_user`
- `claude_project_id`

Their real values come from the list endpoint, `GET /v1/compliance/apps/sessions/remote`, so match the list entry to your transcript by session `id`. One field you needn't look up separately is `scheduled_task_id`, which carries the same value in the envelope as in the list.